**Lookup Guide: Finding a Tool in the Klue Connector for Claude**

The Klue connector in the Claude marketplace lists 24 tools under four prefixes: `klue-cards`, `klue-content`, `klue-answers` and `deals`. The subject of a task points to the family to check.

**A task about a deal** leads to the five `deals` tools. Their names cover opportunities (`deals_find-opportunities`), buyer requirements (`deals_get-buyer-requirements`), competitors (`deals_get-competitors`) and deal tips (`deals_get-recent-deal-tips` and `deals_get-deal-tip`).

**A task about win-loss material** leads to six `klue-content` tools, with three for transcripts and three for reports.

| Action | Transcripts | Reports |
|---|---|---|
| Search | `klue-content_search_win_loss_transcripts` | `klue-content_search_win_loss_reports` |
| List | `klue-content_list_win_loss_transcripts` | `klue-content_list_win_loss_reports` |
| Get | `klue-content_get_win_loss_transcript` | `klue-content_get_win_loss_report` |

**A task about cards or battlecards** leads to the `klue-cards` prefix, where each of the two types has four matching tools.

| Action | Cards | Battlecards |
|---|---|---|
| Extract | `klue-cards_extract_cards` | `klue-cards_extract_battlecards` |
| Create | `klue-cards_create_card` | `klue-cards_create_battlecard` |
| Update | `klue-cards_update_card` | `klue-cards_update_battlecard` |
| Delete | `klue-cards_delete_cards` | `klue-cards_delete_battlecards` |

The same prefix also holds `klue-cards_search` and `klue-cards_fetch`.

**Any other task** leaves three tools to consider. The name `klue-content_search_klue_content` refers to searching Klue content, `klue-answers_match-smart-answers` refers to matching smart answers, and `klue-content_report_data_gap` refers to reporting a data gap.

Separators differ between families, so the names need exact copying. The `deals` and `klue-answers` tools join the words after the prefix with hyphens, while the `klue-cards` and `klue-content` tools join them with underscores.